`CLAUDE_CODE_DISABLE_SHELL_HEAD_START` turns off a Windows improvement from Claude Code 2.1.346 when it is set like this:

```
CLAUDE_CODE_DISABLE_SHELL_HEAD_START=1
```

The improvement makes PowerShell commands start sooner. It applies when Claude Code is used on Bedrock, Vertex or Foundry, and it also applies when telemetry is off.